# Worked example: building a Claude plugin and sharing it with teammates

Priya works in operations at a company on the Claude Team plan, where plugin sharing is turned on. She wants two colleagues to have her setup, so she packages it as a plugin, a bundle of skills, connectors, and sub-agents.

**Building.** Priya uses Plugin Create, the Anthropic-provided plugin that guides a user through making a custom plugin from scratch. She could instead have taken any Anthropic-built template and modified it.

**Checking that it can be shared.** Claude allows sharing of plugins that a user uploaded or created in Customize, and hers qualifies. A second plugin she uses came from a marketplace, so she cannot share that one.

**Sharing.**

1. She goes to Customize > Plugins and finds her plugin.
2. She clicks the three-dot "..." menu beside it and selects "Share."
3. She enters her colleagues' names or emails.
4. She clicks "Share."

Specific people is the option her plan offers. Sharing with a group that the organization has already set up is available only on Enterprise plans, and only with the Share with groups toggle on.

**What recipients see.** The plugin shows up in the Shared with you section of each colleague's Plugins tab, with Priya named as the owner. It is grayed out until the colleague enables it. Sharing also created a link that opens the plugin for anyone it is shared with.

**Afterward.** Both colleagues get Priya's current version. When one of them moves to another project, Priya can stop sharing, which she is free to do at any time.